An on-call site reliability engineer is writing a post-incident review. The service that processes Zoom's notifications crashed overnight, while the front end kept accepting them with nowhere safe to put them. She needs a fix to propose.

For a webhook processor outage, the Zoom plugin's high-volume meeting pattern prescribes two measures: "accept only after queue write, use DLQ replay." The first sets the order of operations, so a webhook is accepted only once it has been written to the queue. In the plugin's ingress path that is the Durable Queue, which sits after Signature Verification and ahead of the Projection Workers. The second measure is replay from the dead-letter queue (DLQ), listed as DLQ Replay in the recovery part of the architecture. The Zoom plugin is a partner-built Claude plugin in Anthropic's knowledge-work-plugins repository.